**I plan a lot of driving trips with several stops. What does the Mapbox connector offer Claude for route planning?**

Its listing in the Claude marketplace names three abilities under the label "Route plans that hold up." You can compare real drive times, and you can plan trips with multiple stops. The third is seeing how far you can get in X minutes from anywhere, where X is the number of minutes you pick, which gives a reachability area for that travel time. Claude builds these plans with live Mapbox data once you describe the trip or map you want.